Monitoring a site's visibility in AI search with Atlan's Claude marketplace plugin "AEO Skills: AI Visibility Audit and Reports" involves a watchlist holding pages and questions, a schedule and reminders, with Search Console or GA4 data as an optional addition. One of the plugin's six skills puts this tracking in place, and it is called `ai-visibility-setup`.